Noor copied the name for her team's Claude Code plugin catalog out of a document that mixes right-to-left and left-to-right text. On screen the name looks ordinary, yet Claude Code reports two errors:

```text
Marketplace name impersonates an official Anthropic/Claude marketplace
Marketplace name cannot contain control or bidirectional-formatting characters
```

The second message explains the cause. When the name of a plugin marketplace includes a control character or a bidirectional-formatting character, Claude Code reports that error in addition to the impersonation error. Noor's paste carried such a character along with the visible letters.

She opens `marketplace.json`, the file that defines the marketplace, deletes the value of `name`, and types it again by hand. A valid name uses letters, digits, `.`, `_`, and `-`, starts with a letter or digit, and contains no `..`. A marketplace already registered under the bad name stops loading, along with its plugins.